The `tres-data-collection-commit` skill, from the TRES Finance plugin for Claude Code, tells Claude to end its response, after reporting the result of a commit, by suggesting the next onboarding step: validating balances against DeBank. A commit is the Tres Finance job that collects on-chain wallet data. The suggestion must stay a suggestion. Claude is told not to auto-trigger the balance validation skill, `tres-asset-balance-validation`, because the commit runs asynchronously and the data may not be ready immediately. The user has to opt in, for example by saying "validate my balances".